The UI State and Components System of the email-agent demo (anthropics/claude-agent-sdk-demos) takes four steps to extend with a custom stateful component:

1. Create a UI state template in `agent/custom_scripts/ui-states/` to define the data structure.
2. Create a React component in `client/components/custom/`.
3. Register the component in `ComponentRegistry.ts`.
4. Create an action in `agent/custom_scripts/actions/` that updates the state.